Code that treats a change from `idle` to `running` as the sign that work has begun breaks once a Claude Managed Agents session is created with events already attached. A non-empty `initial_events` array puts the new session straight into `running`, so the awaited change never happens and the wait never ends. The reliable signal in this case is the `status` value on the response returned by the session create call.